**Tracing where a review case's flagged messages came from**

To learn who sent the messages behind a compliance review case from the Claude API's beta `GET /v1/compliance/review/cases` endpoint, read two fields. The sending organization, to which the case belongs, appears as a UUID in `organization_id`. The sending workspace appears as a `wrkspc_...` value in `workspace_id`. Code must handle a null there: messages without a workspace produce one, and the default workspace can too. The case itself is identified by an `rvc_...` value in `id`, and its `type` is always `compliance_review_case`.

```json
{ "id": "rvc_...", "workspace_id": null }
```